The Google Compute Engine MCP server, a plugin on the Claude marketplace, states its purpose in a single sentence of its listing: "Enables you to agentically manage your cloud compute infrastructure spanning deployment and operations." That wording is the listing's own claim. It names two areas of work, deployment and operations, and one thing being managed, the user's cloud compute infrastructure.